**Access hasn't updated right after an admin edited a role**

If a Claude Enterprise member still sees their old access moments after an admin made an edit, the setup isn't necessarily wrong. Refreshing the browser may be needed to display the new state, and the update itself can take as long as 15 minutes to reach the whole platform. That delay is the normal upper bound for role changes on Enterprise plans.